**Q: Claude Code Migration Kit: how does it know which units are finished?**

It checks the disk. Under the "queues live on disk" rule in the CLAUDE.md of Anthropic's Claude Code Migration Kit, a unit of work is done when its output file exists at the path that the rulebook's naming rules dictate. An orchestrator remembering that the unit was finished never counts. The same rule tells Claude what to do if it finds itself tracking state in conversation: stop and write a manifest instead. The script named for this is `scripts/queue_runner.mjs`.